# How large a Claude Code agent team should be

An agent team in Claude Code is a group of Claude Code instances working together. One session, the lead, coordinates and assigns tasks, while the others, called teammates, work independently. The feature is experimental and off by default; setting `CLAUDE_CODE_EXPERIMENTAL_AGENT_TEAMS=1` in `settings.json` or the environment enables it.

Claude Code imposes no hard cap on how many teammates a team can have. Three practical pressures limit the number instead:

1. **Tokens.** Every teammate has a separate context window and consumes tokens independently, so token cost grows linearly with headcount.
2. **Coordination.** Each added teammate brings more communication, more task coordination and more chances for conflict.
3. **Diminishing returns.** Past a certain point, extra teammates stop producing a proportional speedup.

For most workflows, the recommended starting range is 3-5 teammates, which allows parallel work while keeping coordination manageable. The number of tasks does not set the number of teammates one for one: with 15 independent tasks, 3 teammates is a good place to begin. A larger team is justified only when the work gains from teammates running at the same time, and three focused teammates often outperform five scattered ones.

Task size matters alongside team size. When a task is too small, the overhead of coordinating it exceeds the benefit. When a task is too large, the teammate works for a long time without checking in, and the risk of wasted effort rises. A well-sized task is a self-contained unit with a clear deliverable, such as a function, a test file or a review.